Claude in Amazon Bedrock (`bedrock-mantle`) already uses Messages API request bodies, so they carry over to Claude Platform on AWS. The request-level changes are the base URL, the SigV4 service name, the model IDs and a new `anthropic-workspace-id` header. The `bedrock-runtime` integration, built on InvokeModel or Converse, needs more: its request and response shapes must also be rewritten in Messages API format.